**Tool search server tool availability**

Tool search is a server-side Claude tool that is generally available on all five platforms: the first-party Claude API, Claude Platform on AWS, Amazon Bedrock, Google Cloud Vertex AI and Microsoft Foundry. It carries one condition on Amazon Bedrock. With the `bedrock-runtime` endpoint, tool search works only through the InvokeModel API and not through the Converse API.